When a proof feels too short, the verifier in Anthropic's math-olympiad plugin is told to apply Pattern 40. After any positive finding, it is told to apply two other checks: Pattern 18, which looks for a tautological reduction, and Pattern 19, which compares a derived obstruction with the base obstruction. Both triggers are stated near the top of "Verifier Patterns — Olympiad Subset", the plugin's reference file of mental checks for candidate proofs.